**What's the basic skeleton of a manual tool loop for Claude's Messages API?**

The Claude Cookbook's Python zoom-tool example calls the API inside a loop and makes three checks in order: a paused turn, then tool calls, then a token cutoff with no text. If none applies, it returns the final text. In this outline, `ZOOM_TOOL` is the definition of a tool that crops and magnifies an image region, and `messages` is the conversation so far.

```python
while True:
    response = client.messages.create(
        model=model, max_tokens=8192, tools=[ZOOM_TOOL], messages=messages
    )
    # 1. stop_reason == "pause_turn": append the turn as-is, continue
    # 2. any tool_use blocks: run them, append results, continue
    # 3. stop_reason == "max_tokens", content but no text: ask once for an answer, continue
    return "\n".join(block.text for block in response.content if block.type == "text")
```

This loop has no iteration limit, so add one for production use.